**Handling 401 partway through a multi-step setup**

A 401 error can appear in the middle of registering, checking and attaching an Amazon S3 bucket through the Claude Admin API, even though earlier calls succeeded with the same credential. For customer-owned storage in the Enterprise Frontier Safeguards (EFS) beta, the fix is to obtain a fresh credential. The same advice holds for cURL, the CLI and the Anthropic SDKs. All of them authenticate with a short-lived access token that has the `org:admin` scope.